**So Asana's AI Teammates make the judgment calls themselves once they're running?**

No, those go to a person. Arnab Bose, Chief Product Officer at Asana, gave Anthropic the principle in these words: "AI Teammates should be autonomous on execution, but humans own the decisions." Execution is the work the Claude-powered AI Teammate does alone, and his examples were drafting a brief, triaging requests and flagging compliance gaps. When a judgment call comes up, the AI Teammate brings the decision to a human along with the context that person needs. The level of independence isn't fixed, because teams can adjust how much autonomy an AI Teammate has according to the stakes involved.